Two different replies can come back from the Claude API for the question "How do I solve 5x + 2 = 3 for x?" One is an immediate, complete step-by-step solution, which may help but does not push the student to reason it out. The other is a guiding question, for example "What do you think would be a good first step to isolate x?" The first comes from a request with no added guidance. The second comes from a request with a system prompt, a string telling Claude to be a patient math tutor and not answer directly.